**Q: If I run `/code-review` from Anthropic's Code Review Plugin, it posts straight onto my pull request, right? I'd like to read it privately first.**

It doesn't post unless you ask it to. The `/code-review` command outputs its review to the terminal only by default. The optional `--comment` flag is what posts the review as a comment on the pull request, so the usage is `/code-review [--comment]`. To read the findings yourself first, leave the flag off, and add it when you want the review on the PR:

```bash
# On a PR branch, run locally (outputs to terminal):
/code-review

# Post review as PR comment:
/code-review --comment
```